The `/claim-chart` skill, part of the litigation-legal plugin in Anthropic's claude-for-legal repository, names its output files by chart type. The four patterns below cover, in order, patent infringement, patent invalidity, civil charts and reviews, each written as md, csv and xlsx:

```
claim-chart-infringement-[patent#]-claim[#]-[target]-YYYY-MM-DD.{md,csv,xlsx}
claim-chart-invalidity-[patent#]-claim[#]-[ref]-YYYY-MM-DD.{md,csv,xlsx}
element-chart-[count-slug]-[side]-YYYY-MM-DD.{md,csv,xlsx}
chart-review-[subject]-YYYY-MM-DD.{md,csv,xlsx}
```